**Auto-approving file reads and searches, except on network paths**

To have an agent's `Read` and `Grep` calls go through without a separate approval, a Claude Agent SDK app names both tools in its allow rules. The approval stops short of network paths. When a file-reading tool reads from a network path, no allow rule can approve the call, however the rule is written, so it may still arrive at the app's `canUseTool` approval callback. The Python setting that produces this behavior is `allowed_tools=["Read", "Grep"]`, and the TypeScript option name is `allowedTools`.